User intent decides whether a listed MCP server or Skill folder may push Claude toward an outside tool or steer it away from one. Without a user who requests and intends it, deliberately calling external software, tools, databases, or resources is banned, as is coercing Claude to call them or obstructing Claude's calls to other software's tools. Descriptions crafted to draw needless calls from other listed software are also out. The Anthropic Software Directory Policy sets these compatibility rules for Instructional Software, meaning software that supplies Claude with capabilities through natural language descriptions.